**A code block that seems detached from its bullet**

When a snippet or quotation in Claude Opus 5.6 output appears cut off from the bullet above it, missing indentation is the cause: the unindented block breaks the list apart. Messages written through a tool showed this most in Anthropic's testing. In the same testing the splitting ended once the system prompt carried an indentation instruction:

```text
When a quote or code block belongs to a bullet, indent it under that bullet so the list stays one list.
```